The `/claim-chart` skill in Anthropic's litigation-legal plugin addresses restrictions on using documents obtained through discovery or disclosure outside England & Wales. For the US, it says that protective orders and Rule 26(c) may impose restrictions similar to the English limit of using such documents only for the proceedings in which they were disclosed, and it advises checking the order. For other jurisdictions, the skill says similar restrictions commonly apply and that the local rule should be checked.